**`frontmatter.name` in an MCP skill entry**

`frontmatter.name` names a skill in the `skills/list` entry that an MCP server sends to Claude. It takes 1 to 64 characters made of lowercase letters, digits, and single inner hyphens, and it must match the last folder in the entry's `uri`. One name is off limits: `anthropic-skills` is reserved, and Claude can hide all of the server's skills if any one of them has it.

```json
{
  "uri": "skill://pdf/SKILL.md",
  "frontmatter": { "name": "pdf", "description": "Fill PDF forms" }
}
```

The entry's `resources` member is omitted above.